**Q: I'm writing a Bash validation script for a Claude Code subagent hook. I assumed the command arrives as `$1`. How do I read it, and how do I say no?**

It arrives on stdin. Claude Code passes hook input to hook commands as JSON via stdin. A `PreToolUse` script, which runs before the tool call executes, blocks the call by exiting with code 2 and exits 0 otherwise.

```bash
#!/bin/bash
INPUT=$(cat)

COMMAND=$(echo "$INPUT" | jq -er '.tool_input.command // ""') || { echo "Blocked: can't read hook input" >&2; exit 2; }

if echo "$COMMAND" | grep -iE '\b(INSERT|UPDATE|DELETE|DROP|CREATE|ALTER|TRUNCATE)\b' > /dev/null; then
  echo "Blocked: Only SELECT queries are allowed" >&2
  exit 2
fi

exit 0
```

This script also exits 2 if jq can't read the input. A missing command becomes an empty string and isn't blocked. The case-insensitive keyword match lets other writes through, so use a read-only database user too.